Built-in tools, tools from MCP servers and tools your own application implements all share one control in Claude Managed Agents. It offers three behaviors: run without asking, hold for approval, or let the server assess every call separately. For a custom tool the platform is not the one running the code, which leaves your application responsible for honoring the result. The behaviors are named `always_allow`, `always_ask` and `auto` respectively, and the setting is `permission_policy`.

```json
"permission_policy": { "type": "auto" }
```